A department head collects two requests from colleagues. One teacher wants a brand-new unit-opening lesson on erosion with easier and harder handouts. Another wants a scoring guide and a short quiz. He needs to know whether the tool for leveling lessons handles either one.

Neither belongs to the `k12-lesson-differentiation` skill from Anthropic's anthropics/k12-teacher-skills repository. That skill only adapts a lesson that the teacher brings or names, and it does not create a lesson from scratch.

The erosion request is a new-lesson request that asks for differentiated or leveled materials. That is the job of `k12-lesson-plan-creation`, which delivers it as one package. The second request is also outside the differentiation skill, whose description states: "Not for grading, rubrics, assessment feedback, or quizzes." If the first teacher already had an erosion lesson to adapt, `k12-lesson-differentiation` would be the fit.